Extra JWT (JSON Web Token) claims, a restriction to certain HTTP methods, and another port have something in common for Claude Tag Bundle credentials: none of them exists as a setting in the Claude Tag API, the beta interface for Claude Enterprise organizations. A credential that carries any setting the API lacks gets `read_only` set to `true`, and API updates or deletes then fail with `400` and `credential_read_only`.